**Study questions: Norton in the Claude marketplace**

**Which assistant backs the Norton plugin for Claude?**
Norton's listing says the plugin is backed by the Norton Genie AI assistant, and that it brings real-time, AI-powered scam detection directly into conversations with Claude.

**What tagline does the plugin carry?**
In the Claude marketplace it appears under "Verify scams from web & email".

**Is scam detection its only function?**
No. Norton says users can also put everyday questions to it. The subjects named are security, privacy, identity protection and device performance, and the answers come back within the Claude chat.

**How many tools does the listing name, and what are they?**
Seven tools are named. The three with underscores are `cybersafety_scam_check`, `cybersafety_threat_advisor` and `product_kb_support`. The four one-word names are `message`, `email`, `troubleshooting` and `recommendations`.

**Which tool name contains the word "scam"?**
That is `cybersafety_scam_check`. The other tool that shares its prefix is `cybersafety_threat_advisor`.

**Does device performance fall within the plugin's scope?**
According to Norton it does. Device performance is one of the four everyday topics, listed after security, privacy and identity protection.

**Whose claims are these?**
The descriptions of real-time detection and of "trusted answers" come from Norton's own listing for the plugin in the Claude marketplace.